Elena administers developer tools and has limited which models her teams may use. Some teams have helpers that name a model she excluded, and she needs to know what those helpers will run on.

Her limit is the `availableModels` allowlist in Claude Code settings. When it blocks the model set for a subagent other than `web-fetch`, Claude Code uses the first of these that applies:

1. If the blocked value is a family alias, the newest permitted version in that family, on providers that support this substitution.
2. The model in `CLAUDE_CODE_SUBAGENT_MODEL`, if that variable is set, subject to these same rules.
3. The main conversation's model or, for a nested subagent, the spawning subagent's model.

A helper whose blocked value is a full model ID skips the first step, since that step covers only family aliases.